**How to turn on server-side refusal fallback in the C# SDK**

A refusal fallback lets a second Claude model serve a request that the first model declined. On the Claude API this behavior is opt-in. If you configure nothing, a refused request just stops, with `StopReason` equal to `"refusal"`.

**Step 1: use the beta endpoint.** Server-side fallback is a beta feature, so the request goes through `client.Beta.Messages` and uses the `MessageCreateParams` from `Anthropic.Models.Beta.Messages`.

**Step 2: add two properties to the request.**

```csharp
Fallbacks = new Default(),
Betas = ["server-side-fallback-2026-07-01"],
```

`new Default()` is how C# expresses the API's `"default"` form. Including these two lines is the recommended default whenever your code targets `claude-fable-5-2`, `claude-fable-5-1`, `claude-opus-5-6`, `claude-opus-5-5`, `claude-opus-5`, `claude-sonnet-5-6` or `claude-sonnet-5-5`.

**Step 3: know what you get.** The outcome depends on the category of the decline. Where that category has a recommended fallback model, that model re-serves the request within the same call. Where the category has none, the refusal stands.

**Step 4: keep handling refusals.** Because some declines remain, test `response.StopReason == "refusal"` after the call. When it matches, `response.StopDetails` provides structured information: read the category with `details.Category?.Raw()` and the accompanying text with `details.Explanation`, after binding the object with `response.StopDetails is { } details`.

This server-side setting is documented only for the Claude API and Claude Models on Google Cloud (Anthropic managed).